The MCP Antitrust Policy is the basis for one limit on the Model Context Protocol (MCP) Authorization Interest Group: competitively sensitive or non-public business information is out of scope. The group brings together MCP implementers, identity-provider vendors, and security practitioners, and information of that kind is excluded from what they discuss in the `#auth-ig` channel and on the recurring call.